Tracing a prompt from a Swift app to Claude shows a direct hop from the app to the Claude API. No Apple service sits between them, and Apple sees neither what the app asked nor what Claude answered. This is how requests travel with Claude for Foundation Models, the beta package that lets an app reach Claude by way of Apple's Foundation Models framework and its `LanguageModelSession` API.